Archiving a workspace linked to an Enterprise Frontier Safeguards (EFS) customer's user profile on Claude Platform can't be undone. It detaches the workspace's bucket and stops requests, though not always at once. The workspace's files and message batch results are not deleted, and after archiving they can be neither downloaded nor deleted. A platform downloads what it needs and deletes what it must erase before it archives.